**Q: I fetched one of our Claude Tag Slack channels and half its settings came back null. That means those features are switched off in the channel, right?**

No. Get Slack Channel in Anthropic's beta Organization API returns one channel and its settings, and by default `settings` shows only what the channel itself stores. A null there means the setting is not set on the channel and is inherited from a settings level above it. To see what actually applies in the channel once those higher levels are taken into account, pass `include_inherited=true`:

```
GET /v1/organizations/claude_tag/slack_channels/{id}?include_inherited=true
```

Without that parameter you are reading the channel's own stored values; with it you are reading the values in effect there.